**A colleague told me Claude has switches for keeping a laptop from going to sleep, but I can't find them in Claude Desktop on 3P. Am I missing something?**

Your organization may have disabled them. Claude Desktop on 3P has a boolean managed-configuration key, `keepAwakeEnabled`, labeled "Allow keep awake" and available since version 2.7032.0. It lets Claude keep the device awake.

When the key is off, Claude never prevents the device from sleeping, and it hides its keep-awake switches, which would explain why you see none. The key belongs to the managed configuration, so ask the person who administers the app whether `keepAwakeEnabled` has been turned off.